**Our stored chats contain thinking blocks written by Claude Opus 5. If we continue them on Claude Opus 5.6 with a new system prompt, do those old blocks fail the prefix check?**

On the Claude API, the prefix check doesn't cover them. This check, which compares `system`, `tools`, and earlier messages with what preceded a thinking block, applies when two things hold: a model with preserved thinking produced the block, and the request goes to a model with preserved thinking.

Claude Opus 5 isn't in that group. It doesn't run the check, and its blocks are outside it. Claude Opus 5.6 is in the group, so the blocks it adds from then on are checked whenever you send them back to it or to another such model, like Claude Sonnet 5.6.